**Could someone show me a whole PHP create call for an MCP-using agent? I keep finding fragments and can't tell how the pieces fit in Claude Managed Agents.**

One beta call, `$client->beta->agents->create()`, takes `name`, `model`, `mcpServers` and `tools`. The `tools` array can hold the agent toolset and an MCP toolset together. The classes below come from `Anthropic\Beta\Agents` and assume Claude PHP SDK 1.0.0+.

```php
$agent = $client->beta->agents->create(
    name: 'GitHub Assistant',
    model: 'claude-opus-5-6',
    mcpServers: [
        BetaManagedAgentsURLMCPServerParams::with(
            name: 'github',
            url: 'https://api.githubcopilot.com/mcp/',
        ),
    ],
    tools: [
        BetaManagedAgentsAgentToolset20260401Params::with(
            defaultConfig: BetaManagedAgentsAgentToolsetDefaultConfigParams::with(
                permissionPolicy: BetaManagedAgentsAutoPolicy::with(),
            ),
            configs: [
                BetaManagedAgentsWebFetchToolConfigParams::with(enabled: false),
                BetaManagedAgentsWebSearchToolConfigParams::with(enabled: false),
            ],
        ),
        BetaManagedAgentsMCPToolsetParams::with(mcpServerName: 'github'),
    ],
);
```

Agents are persistent, so run this during setup, outside the request path, and store the ID. The server's credentials go in a vault.